# Incident review: a nightly Terraform run that stopped after a token swap

**Context.** A platform team manages service accounts and federation rules on the Claude API with the Anthropic Terraform provider. The nightly job supplies its credential through `ANTHROPIC_AUTH_TOKEN`.

**What happened.** An engineer replaced the job's token with one issued from a federation profile whose rule has only `workspace:developer`. That night, `terraform plan` stopped with "Cannot tell whether the resource exists". No resource was removed from state.

**Why the variable made no difference.** A token placed in `ANTHROPIC_AUTH_TOKEN`, or in the provider block's `auth_token`, is treated as the credential that it came from, so the new token was a federation credential without `org:admin`. A token from the federation environment variables is likewise counted as a federation profile.

**Why Terraform stopped.** A federation profile or login without `org:admin` gets "not found" from the API for service accounts, workspace service accounts, and federation resources. A login that holds `org:admin` gets the same answer once its owner is no longer an organization admin. Only an API key receives a clear refusal. Terraform therefore can't tell whether resources it already manages still exist, and `terraform plan`, `terraform apply`, and `terraform destroy` all halt and keep them in state.

**Rejected fix.** Someone proposed an Admin API key. Service accounts, workspace service accounts, federation issuers, federation rules, and federation rule workspaces accept only an `org:admin` token, which means a federation rule with `org:admin` or a login with `--scope org:admin`. An Admin API key and a workspace-scoped Developer API key both fail on these endpoints.

**Resolution.** The team gave the provider block that manages these resources a credential with `org:admin`, confirmed that the credential's service account had the admin organization role, and ran the command again.